**The user replies again: original model or replacement?**

Imagine a coding assistant built on Claude Sonnet 5.6. One request is declined, `claude-sonnet-5-5` answers it instead, and the user types a follow-up. The recommendation on Claude Platform is to send that follow-up, and those after it, to `claude-sonnet-5-5` rather than returning to Claude Sonnet 5.6. The rule is general: after a refusal has been resolved by another model, the conversation continues on the model that produced the answer, which is the fallback model.